**Testing models on patent work**

Recognizing chemical structures, interpreting complex diagrams and reasoning in several steps over long technical documents are tasks that one company uses to test frontier models for patent work. By that company's account, Claude Opus 4.7 marked a clear advance that helps it with drafting, prosecution, search and litigation-grade claim charting. The company is Solve Intelligence, quoted on Anthropic's Claude for legal teams page.